A graduate student studying gestures in remote interviews wants her own C++ code to run on every picture coming out of a Zoom call on Windows, and she cannot see where that code should go.

It goes in a renderer delegate, the object that receives video frames. In the Zoom plugin's raw video capture guide for the Windows Meeting SDK, hosted in Anthropic's knowledge-work-plugins repository, that class derives from `IZoomSDKRendererDelegate` and overrides three callbacks. `onRawDataFrameReceived` is called when a new video frame arrives, which is where her analysis belongs. `onRawDataStatusChanged` is called when raw data status changes, and `onRendererBeDestroyed` is called before the renderer is destroyed.

```cpp
class ZoomSDKRendererDelegate : public IZoomSDKRendererDelegate {
public:
    void onRawDataFrameReceived(YUVRawDataI420* data) override;
    void onRawDataStatusChanged(RawDataStatus status) override;
    void onRendererBeDestroyed() override;
};
```